To tell which view type a Zoom Meeting SDK web integration is built on, the identifier that it uses is the clue. The Zoom plugin for Claude, a partner-built plugin in Anthropic's knowledge-work-plugins GitHub repository, pairs each identifier with one view in its breakout rooms reference. An integration working with `ZoomMtgEmbedded` is on Component View, and one working with `ZoomMtg` is on Client View. These are the two web view types, and the reference warns against assuming that an API found in one also exists in the other.